**The `import httpx2 as httpx` alias and its limit**

`import httpx2 as httpx` binds the name `httpx` to the fork used by the `anthropic` Python SDK 1.x. In a module that uses `httpx` only for the SDK, it is the single required edit:

```python
import httpx2 as httpx
from anthropic import Anthropic, DefaultHttpxClient

client = Anthropic(
    timeout=httpx.Timeout(60.0, connect=5.0),
    http_client=DefaultHttpxClient(proxy="http://proxy.example", transport=httpx.HTTPTransport(retries=1)),
)
```

A module that also reaches other services through `httpx` takes a different route: it imports both libraries and switches only the SDK-bound objects to `httpx2`.